A subtitle-checking service for film distributors reviews several reels at the same time inside one Claude Managed Agents session. Its weekly report claims more working time than passed on the wall clock, and the developer suspects a bug.

The report reads `stats.active_seconds`, which adds up each thread's time separately. When threads run concurrently, the same second is counted once for every thread that was busy in it. The session object has a second field with the same final name, `usage.active_seconds`, which measures the time during which at least one thread was running and counts any overlap only once.

Suppose two threads each work for 30 seconds over exactly the same period. `stats.active_seconds` then sums to 60, while `usage.active_seconds` shows 30. A report on how long the session was busy should switch to the `usage` field. The `stats` field answers how much per-thread time accumulated in total.